**The CLI's `--beta` flag**

`--beta` is the Claude Platform CLI flag that takes beta names, the identifiers of experimental Claude API features. A single flag can carry several names separated by commas, and the flag can also be repeated once per name. Both forms below enable the betas `feature1` and `feature2`:

```text
--beta feature1,feature2
--beta feature1 --beta feature2
```